`<name>@synced` is the identifier under which Claude Code loads a plugin that a person installed from Anthropic's directory on claude.ai. The directory is the catalog that users browse on claude.ai and in Cowork to add plugins and connectors. Installing from it on claude.ai puts the plugin on the person's account, and Claude Code picks it up from there. A listed plugin named `deploy-helper`, for example, loads in that person's Claude Code sessions as `deploy-helper@synced`.